`morning-plant-pulse` in Anthropic's Claude for Manufacturing plugin can be re-run for a day it has already reported. The re-run overwrites that day's record and updates the same dashboard, never creating a second record or a second page. This lets a late export replace a `data_complete: false` record with the complete one. One case does produce a new dashboard: if the existing one was renamed, the title lookup cannot find it, so a new one is created and the run says so.